Nadia bundled an MCP server into her Claude Code plugin so that support engineers could look up tickets from a session. The server is defined in `.mcp.json` at the plugin root, the plugin's own directory. Claude isn't pulling in any ticket data, and she doesn't know whether the server is even up.

Claude Code shows a server's status through the `/mcp` command, which she runs inside the session:

```text
/mcp
```

A healthy server is listed as connected. If Nadia's server appears that way, its connection is working. If it isn't listed as connected, she turns to Claude Code's troubleshooting guidance for MCP servers that don't start.